A backend engineer named Tunde keeps a small shell script that checks file paths. He wishes it would run by itself at the moment Claude Code is about to write a file, without him having to remember to call it.

What he needs is a hook. In Claude Code, a hook is a custom shell command that the user creates and that executes automatically when a targeted event occurs in the session. Claude being about to write a file is one such event, and the user submitting a prompt is another. Anthropic's December 11, 2025 article on configuring hooks lists the kinds of work a hook can do: intercept actions before they execute, inject agent context, automate approvals, or block operations before they happen. Tunde's script becomes a hook once he attaches it to the event that precedes a file write.